Cheaper on one draw, more expensive on the next, and ahead on solved cases both times: that was how a top-tier Claude model at low effort compared with a mid-tier model at medium effort in one measured program. The cost ratios were roughly 0.8× and 1.5×, against a mid-tier figure that came from a single draw. No cheaper-and-better configuration was actually overlooked there, since the mid-tier run fell below the quality floor and would have triggered escalation even in a bottom-up sweep. The result counts as evidence of overlapping cost bands between adjacent tiers.